**I already have a working tool registered with `server.registerTool`. What exactly do I change to attach a UI to it for Claude?**

Make three changes, using the JavaScript MCP Apps SDK (`@modelcontextprotocol/ext-apps`). Replace `server.registerTool(` with `registerAppTool(server,`, add a `_meta.ui.resourceUri` entry naming your `ui://` resource, and return a `structuredContent` object for the UI to read:

```js
const DICE_UI = 'ui://quickstart/dice';

registerAppTool(
  server,
  'roll_dice',
  {
    title: 'Roll dice',
    description: 'Roll `count` dice with `sides` sides each. Returns each roll and the total.',
    inputSchema: {
      sides: z.number().int().min(2).max(100),
      count: z.number().int().min(1).max(10).default(1),
    },
    _meta: { ui: { resourceUri: DICE_UI } },
  },
  async ({ sides, count }) => {
    const rolls = Array.from({ length: count }, () => 1 + Math.floor(Math.random() * sides));
    const total = rolls.reduce((a, b) => a + b, 0);
    return {
      content: [{ type: 'text', text: `Rolled ${count}d${sides}: total=${total}` }],
      structuredContent: { sides, count, rolls, total },
    };
  },
);
```

The HTML resource at that URI is registered separately with `registerAppResource`.